Claude Sonnet 4.5 and Claude Sonnet 4 still had the 1M token context window only as a beta on March 13, 2026, when it left beta for Claude Opus 4.6 and Claude Sonnet 4.6. On March 30, 2026, Anthropic set April 30, 2026 as the end of that beta. After that date the `context-1m-2025-08-07` beta header would have no effect on the two older models, and requests exceeding the standard 200k-token context window would return an error. The stated migration targets were Claude Sonnet 4.6 and Claude Opus 4.6.